Only three kinds of difference from the reference deployment are acceptable in a Docker Compose install's `setup` service and `.env` when you replace the setup-created certificate authority (CA) of a Claude Enterprise MCP tunnel: your own values, forward proxy lines, and a `COMPOSE_PROJECT_NAME` line. Fix anything else beforehand. A Helm or Argo CD install is ready when `setup.skip` isn't `true`, `tunnel.domain` has a value, and the sole entry under `certificates` is `setupTokenSecret`, pointing at the `tunnel-setup` Secret. Look for these in `values.yaml` or the Argo CD Application.